The `organization_id` parameter on Claude Enterprise Plugins API reads accepts either the organization UUID displayed in claude.ai's settings or the `org_`-prefixed form of that ID. Anything else is malformed and returns `400`. A correctly formatted value can still fail: the response is `404` when the named organization is not under the key's parent organization, or when the Plugins API is not available to that organization. A key unable to read linked organizations also gets `404` for naming any organization but its own.